**I diffed two consecutive Claude API requests and found my caching bug: `cache_control` sits on a different block each time. Should I stop moving it?**

No, that difference is harmless. A `cache_control` marker sets a cache breakpoint, and in a multi-turn conversation it moves forward to the last block of the newest turn. Adjacent requests therefore always differ in where the marker is. Blocks that carried it earlier are still cache hits, so the move invalidates nothing.

Strip every marker of this shape from both logged payloads before comparing them:

```json
"cache_control": {"type": "ephemeral"}
```

With the markers gone, the first difference left inside the part that both requests share is the real invalidator.